"Inference credential" describes a role in self-hosted Claude Managed Agents, and different secrets can fill it. It is what your server uses to authenticate model calls to the inference provider you configure. Examples include a Claude API key, your cloud provider's credential, and the token that your model gateway accepts. The range reflects the choice of providers: the Claude API by default, or Amazon Bedrock, Claude Models on Google Cloud (Google managed), Microsoft Foundry, or your own model gateway.